**Quick reference: holding on to history with async tools**

Developers using async tools in the Claude Messages API often need to decide what to store and what to leave unmodified. An async call can keep running across turns and receive a late result, one that arrives further into the conversation. The wait tool is the `tools` entry that Claude calls to wait.

**Store the request that led to a wait call.** It is the request to resend with `max_tokens: 0`, before the prompt cache expires, when a wait might outlast the cache's lifetime. Certain requests can't use that setting.

**Store the messages before a `compaction` block if a call was running there.** Under compaction at a token threshold they could otherwise be dropped. The running call needs them in order to accept results, and they stay after it ends.

**Store a record of which calls are running.** With structured outputs, Claude can finish a turn before a call does. Your record, or a schema field that reports whether the work has finished, tells you if the JSON is final.

**Leave the wait tool entry as first declared.** A later addition changes `tools` and invalidates the prompt cache. Adding or editing the entry can also fail the prefix check used by preserved thinking.

**Leave earlier results unedited.** Changing a result that precedes a response with a thinking block can fail the same check, with an outcome that depends on the model.